System statuses in Zoom Contact Center are reached through classic OAuth scopes named for preferences rather than for statuses. The scopes reference of the Zoom plugin in anthropics/knowledge-work-plugins places creating, updating and deleting a system status under `contact_center_preference:write:admin`. Listing system statuses and getting one of them are placed under `contact_center_preference:read:admin`.